**When the evaluation budget runs out with criteria unmet**

A Claude Managed Agents session on Amazon Bedrock (beta) can use up its outcome evaluation budget while some criteria remain unsatisfied. The session does not go idle immediately: it takes one last acknowledgment turn first, and evaluation does not run again. An application recognizes this case by the verdict `max_iterations_reached` in the `result` field of the `span.outcome_evaluation_end` event.